**`managed_settings.source_behavior`**

`managed_settings.source_behavior` reports the `managedSourcesBehavior` value that Claude Code read for a session. It is an attribute of the `claude_code.managed_settings_resolved` OpenTelemetry event, which requires Claude Code v2.1.274 or later, and it holds either `"first-wins"` or `"merge"`. When no source sets the `managedSourcesBehavior` key, the attribute reads `"first-wins"`.